**More room, and a bigger bill late in a session**

A screenwriting coach used to force writers into a new chat every few scenes because Claude Haiku 4.5 ran out of space. After moving to Claude Sonnet 5.6, its developer dropped that rule, and then noticed that the later messages of a marathon session cost more than the visible text suggests.

Both effects are expected. Claude Sonnet 5.6 has a larger context window (how much a conversation can hold) and a larger output limit than Claude Sonnet 4.5, Claude Sonnet 4 and Claude Haiku 4.5. On Claude Sonnet 5.6, thinking from earlier turns also stays in context, and it is billed as input. Long conversations can therefore cost more.

When budgeting, the developer should measure token usage across a full-length session, counting the carried thinking, and avoid extrapolating from the opening exchanges.